Teams that want to bring down what they pay to run Claude on AWS are the audience for a technical session that Anthropic and AWS have scheduled for October 21, 2026. The hour runs from 10:00 to 11:00 AM PT and is meant to show how to optimize the cost of Claude on AWS. The webinar's full title is "Tokenomics on AWS: Control and optimize your Claude spend."